While reading transcripts from an analytics-export agent, you see that a CSV's address ends in a long signature string that the file host added after a redirect. Your code also builds local filenames from that address.

In the browser use tool (`browser_toolset_20260801`), your application reports downloads as `state_changes` entries in a `browser_state` block, and the API renders each entry's `url` into text that Claude reads. That `url` comes from the remote server and often carries signed query-string credentials after redirects.

Strip query parameters that you don't want in Claude's context. For example, report `https://example.com/exports/report.csv` without its trailing `?signature=...`. Sanitize the URL before reporting it, and also before using it in a filesystem path. The API quotes and escapes the value and enforces length and character limits, but those limits are a minimum and don't replace your own sanitizing.